**Reply to a new colleague: what a fast Claude Opus 5 request needs**

You asked what changes when a Claude Opus 5 call on the Claude API moves to fast mode, the setting that trades premium pricing for up to 2.5x higher output tokens per second. There are steps to take first, and there is one area where nothing moves.

Start with access. Fast mode on Claude Opus 5 is in research preview, and the way in is to contact your account manager. Code changes alone will not stand in for that step.

Once access is in place, each Messages API request needs both of these:

1. The parameter `speed: "fast"`.
2. The beta header `fast-mode-2026-02-01`.

To confirm the result, read `usage.speed` in the response. It shows `"fast"` or `"standard"` according to how the request ran.

The area that stays put is the endpoint, and with it zero data retention (ZDR). Fast mode is not a separate service with its own address. It is the ordinary Messages API endpoint backed by faster inference, and ZDR applies regardless of the speed setting. One exception belongs next to that statement whenever you repeat it: restrictions on fast mode's ZDR eligibility apply to Covered Models.

For completeness, here is the full data handling status of fast mode:

| Item | Status |
| --- | --- |
| Zero data retention | Eligible, with restrictions for Covered Models |
| HIPAA readiness | Eligible |

Both rows refer to one endpoint, `/v1/messages` called with `speed: "fast"`.